**Q: We'd happily trade a little accuracy for speed. If I tell `/claude-api latency-optimize` that, will it switch us to a weaker setup by itself?**

No, the choice stays with you. The setting you want is "Allow a quality drop". With it, the workflow also keeps faster changes that score lower on your project's eval, as a smaller Claude model or a lower effort level might. For each such change, it reports the eval score and the time beside today's score and time, so you can see how much quality is given up for how much speed. You then pick what to apply.

This differs from the default, "No drop", which keeps only changes that score at least as well as today, allowing for normal run-to-run noise.